**`data_only=True` in openpyxl's `load_workbook`**

`data_only=True` makes openpyxl's `load_workbook` return a spreadsheet's cached values with the formulas gone. Without it, the default load returns formula strings and no values. Anthropic's xlsx skill draws two lessons from this. First, reading a model's formulas and its values takes two `load_workbook` passes, since one pass cannot give both. Second, a workbook opened with `data_only=True` must be handled with care: it has no formulas left, so saving it permanently replaces every formula with a literal.